# Decision guide: deciding that Claude Code's work is finished

When Claude Code announces that a task is done and it turns out not quite to be, the cause is usually that Claude had no way to check its own work. The remedy is to give it a check to run. Two decisions follow, and each offers a choice between a non-deterministic option, where Claude (the model) decides, and a deterministic option, which you configure and which does not depend on Claude's judgment.

**Decision 1: what determines that the task is done?**

- Claude decides when you rely on a request for evidence, the `/goal` command or the `/code-review` command.
- Your configuration decides when you rely on tests, a typecheck, a `Stop` hook or CI. A hook is an instruction that Claude Code, the harness, applies without leaving it to the model.

Choose from the second group when a check has to pass before anything counts as done. Asking for evidence in a prompt still leaves the verdict with Claude, and the same is true of `/goal` and `/code-review`.

**Decision 2: who has the last word?**

- Accepting Claude's summary of what it did gives Claude the last word, which is non-deterministic.
- Branch protection, or a person who approves the merge, places the last word outside Claude, which is deterministic.

As an example, a team that wants a guarantee at both points could have tests and CI define completion and require a person to approve the merge. Claude's summary is then useful reading for that reviewer, but it does not settle whether the change goes in.